For Linked billing in Claude Platform OAuth (beta), where customers link their Claude organizations to your app for billing, the browser redirect uses a `request_uri`. Your back end obtains that value beforehand by sending the authorization parameters to `auth.claude.com`. This step is required for Linked billing and is called a pushed authorization request, or PAR (RFC 9126). If the `request_uri` has expired or was already used, an error page appears instead of a redirect, and you start over with a new PAR.